**Q: First time operating an MCP tunnel for Claude Platform. Is there a special way to store its keys, and what should trigger a page to on-call?**

For storage, use what your organization already has. Apply your secrets-management practices to the private keys and tunnel tokens so that they are protected at rest.

For alerting, monitor the logs of the tunnel stack, which includes the proxy and cloudflared, and raise alerts on three kinds of signal: warnings, errors and unusual traffic patterns. Warnings belong on that list along with errors, so avoid an errors-only filter.

Both practices are recommended hardening for MCP tunnels on Claude Platform, a feature in research preview.